Guests of a hiking-tour operator type questions about a trail guide into an app. The guide has been uploaded as a PDF from Java, and the developer now needs a message to Claude to point at it.

In the Claude Java SDK, a file uploaded through the Claude Files API is attached with a `DocumentBlockParam`, the document block of a message. Its `.fileSource(...)` method takes the ID from the `FileMetadata` that the upload returned:

```java
FileMetadata meta = client.files().upload(
    FileUploadParams.builder()
        .file(Paths.get("/path/to/doc.pdf"))
        .build());

DocumentBlockParam doc = DocumentBlockParam.builder()
    .fileSource(meta.id())
    .build();
```

One failure case needs handling. A file can be given an expiry at upload, and a message that references an expired file fails. If seasonal guides are uploaded with one, the app should stop sending their IDs once they lapse. The header-free `client.files()` call needs SDK 2.56.0 or later.